**Judging an instruction file on its text alone**

An author has rewritten an instruction file for a Claude agent and wants to know only whether the new text is better. Whether the agent locates the file is a separate matter that would muddy the result. The remedy is to take discovery out of the eval so the model receives the text outright. When hill-climbing with `/claude-api hillclimb`, that means having the eval append the file directly into the system prompt.